**We poll every few minutes to find out whether a scheduled Claude Managed Agents run failed. It feels wasteful. Is there a push option?**

Use webhooks. As of June 30, 2026, webhooks for Claude Managed Agents cover three lifecycles: agents, deployments, and deployment runs. A failed scheduled run is one of the things you can react to, so you can retire that polling loop. The same coverage lets your application respond when a new agent version is published or when a deployment is paused. The supported event types for these lifecycles are grouped as Agent events, Deployment events, and Deployment run events.